**Handover memo: the secrets you now maintain for our webhook-woken agents**

You are taking over our Claude Managed Agents (beta) worker. It is written in TypeScript, serves a `self_hosted` environment where tools run in our own containers, and is woken by webhooks. Two long-lived values are in your care.

**The environment key.** `ANTHROPIC_ENVIRONMENT_KEY` looks like `sk-ant-oat01-...` and lets the worker use this one environment's work queue. It was made on the environment's Console page with "Generate environment key". When you read the startup code you will find it passed in two spots, as `authToken` on the client and as `environmentKey` on `EnvironmentWorker`, the SDK class that polls the queue and runs tools. That repetition is intended, so leave both in place. Python code uses `auth_token=` and `environment_key=` for the same purpose. Should we ever move to Claude Platform on AWS or Claude Models on Google Cloud (Anthropic managed), a Console-generated environment key will not work there.

**If that key is exposed.** Custody and rotation belong to us. Anthropic is unable to fast-revoke a leaked environment key, so waiting on them is not a response. The key lives in our secrets manager; whenever it shows up somewhere it should not, rotate it.

**The webhook signing key.** `ANTHROPIC_WEBHOOK_SIGNING_KEY` has the form `whsec_...`. We need it because we use webhook-driven wake: it is what incoming webhook signatures are verified against. You will not see it passed anywhere in the handler. The SDK reads the environment variable automatically for `client.beta.webhooks.unwrap()`, so the only requirement is that the variable is set in the process that receives webhooks.